`server.shutdown_delay` and `server.max_connections` show two of the value types that self-hosted Claude Managed Agents settings accept:

```yaml
server:
  shutdown_delay: 30s
  max_connections: 500
```

The first is a duration, written as a number with a unit, such as `30s`, `5m`, or `1h`. The second is an integer, written as plain digits with no sign, leading zero, or underscore. A third type, the list, is a YAML list in the settings file and a comma-separated string in an environment variable.